**Seeing which files belong to a session**

After a Claude Managed Agents run, an application can look up the session's files to find the report the agent wrote. The lookup goes through the Files API, which is in beta as a feature of its own, and so the session filter `scope_id` needs the Managed Agents beta header `managed-agents-2026-04-01` alongside it. In Python, both values are arguments to `client.beta.files.list`:

```python
outputs = client.beta.files.list(
    scope_id=session.id,
    betas=["managed-agents-2026-04-01"],
)
```